**How do I cut off Claude's access to my Scriptivox account later?**

Go to your Scriptivox Connected apps page. Scriptivox, the transcription service available as a plugin in the Claude marketplace, lists every app connected to your account there, so a connection to Claude appears on it too. The page offers two controls: you can switch AI access off, or you can disconnect the app. It also shows when each app was last used, which helps you spot a connection you no longer need before deciding what to do with it.